**Q: I keep hearing "use an external organization" for EFS customers, but we run Claude on Amazon Bedrock. What's the equivalent there, and is Google Cloud the same?**

On Amazon Bedrock, the equivalent is a separate account. On Claude Models on Google Cloud (Google managed), it's a separate project. In both cases, that account or project takes the place of the separate external organization you would otherwise use when offering Enterprise Frontier Safeguards (EFS) to end customers, the term for your own customers.

If you have both promptable and non-promptable offerings, they can share the same separate account or project. For a non-promptable offering on a cloud platform, ask your account team which requirements apply before you create any user profiles.